**Questions and answers on the scope of five Claude Code 2.1.340 changes**

Many entries in the 2.1.340 release of Claude Code apply only to a certain platform, plan or role. These answers state the conditions.

**Which Macs run computer use in the background?**
Those on macOS 15 or later. Background operation means the user can keep using the Mac. Anyone who prefers the earlier behavior changes "How Claude uses the apps you allow" in `/config`.

**Who can lock the effort level?**
Admins can, for their organization, through `lockedEffortLevel`, which 2.1.340 added to managed settings.

**Which plans get the new Claude Tag record?**
Enterprise plans do. Claude Tag is Claude in Slack, and the record appears in the Compliance API when Claude is first added to or used in a Slack channel. It includes Slack IDs.

**Does archiving a cloud session ask for confirmation?**
In Claude Code on the web, archiving an idle cloud session usually skips the confirmation when background tasks are running. Archiving can stop those tasks.

**Which plugins need a new version before listing edits take effect?**
The rule covers plugins from third-party marketplaces. Most edits to such a plugin's marketplace listing now reach a user only with a new version or a reinstall.

**What does a git template have to do with plugin downloads?**
A git template can contain an address rewrite, known as `insteadOf`. When git can't apply that rewrite, the plugin download fails.